The Add RBAC Group Member endpoint of the Claude API, available to Claude Enterprise organizations only, answers a successful request with HTTP 200 and a JSON `RBACGroupMember` object like this one:

```json
{
  "created_at": "2024-10-30T23:58:27.427722Z",
  "email": "user@example.com",
  "rbac_group_id": "rbac_group_012rppKaSVsmTo6NqRDXQXNF",
  "type": "rbac_group_member",
  "user_id": "user_01WxYzAbCdEfGhJkMnPqRsTu"
}
```

The body shows which User was added, that User's email, the RBAC Group's ID and the time at which the User was added.